**My batch job runs for hours. Won't a 600-second token die halfway through?**

*We're on AKS with Entra Workload Identity, and the Anthropic federation rule has `"token_lifetime_seconds": 600`. I'm not even sure which token that number governs.*

It governs the Anthropic access token, the credential you get back when the Entra token is exchanged at `POST /v1/oauth/token`. With `600`, each of those access tokens lasts ten minutes. The field has no effect on the lifetime of the Microsoft Entra token.

A long job doesn't need a larger value for that reason, because the Anthropic SDK refreshes the access token for you. Don't confuse the field with `max_jwt_lifetime_seconds`, which sits on the federation issuer and caps the Entra token lifetime that Anthropic accepts.